For the Claude API to accept the answer to a turn of desktop actions from `computer_toolset_20260801`, three conditions must hold. Every `tool_use` block has a `tool_result`, and all of them sit in one new `user` message. Each result points at its call through `tool_use_id`. Each also repeats the toolset label of its call, because a missing or mismatched label causes rejection:

```json
{
  "type": "tool_result",
  "tool_use_id": "toolu_01Ppr3sZ3TnE9m6VUu4RyH2K",
  "toolset_name": "computer",
  "content": [{ "type": "text", "text": "OK" }]
}
```

That label is the `toolset_name` field, set to `computer` for these actions.